**Picking a verification method for EFS**

*Asked tersely:* EFS on Claude Platform. Which verification check applies when?

*Answer:* For Enterprise Frontier Safeguards (EFS), the bucket decides, and there are three cases.

| Situation | Check |
| --- | --- |
| Your platform holds the bucket | Send harmless test requests with the customer's user profile ID through the workspace with EFS on, then watch for new objects under `slab/` or `safeguards-data/slab/` |
| Your platform holds the bucket, and another workspace already sends data to it | Follow "Check your setup" in the EFS setup guide |
| The customer holds their own bucket | Use the check for a linked workspace |

In the first case, real traffic waits 10 minutes after the first new object appears.